`phone:delete:users_calling_plan` is the granular OAuth scope for unassigning a Zoom Phone user's calling plan, and its resource name differs from the other two calling plan scopes. Assigning a plan uses `phone:write:calling_plan` and updating one uses `phone:update:calling_plan`, neither with the `users_` prefix. The Zoom plugin's `granular-scopes.md`, in Anthropic's knowledge-work-plugins repository, lists all three unsuffixed and also with `:admin` or `:master`.